**How to build the Anthropic Terraform provider and run it locally**

These steps take a checkout of anthropics/terraform-provider-anthropic, the repository of the Anthropic Terraform provider, to a local build that Terraform can use.

**1. Install the prerequisites.** Development needs Go and the Terraform CLI. Go can be installed manually, and the minimum version is whatever the `go` directive in the repository's `go.mod` file states, so read that file to find it.

**2. Set up the repository.** Run two scripts in this order:

```sh
$ scripts/bootstrap
$ scripts/build-provider
```

Together they install all the required dependencies and build the provider binary, which is placed in the root directory of the repository.

**3. Point Terraform at the checkout.** The `dev_overrides` setting directs Terraform straight at the repository checkout. Edit `~/.terraformrc`, or create it if it does not exist, so that it looks something like this:

```hcl
  provider_installation {
    dev_overrides {
      "anthropics/anthropic" = "/local/path/to/this/repo"
    }
    direct {}
  }
```

Replace `/local/path/to/this/repo` with the path to your own checkout. The `direct {}` block sits beside `dev_overrides`, inside `provider_installation`.

**4. Run Terraform without initializing.** With the override in place, skip `terraform init` and run `plan` or `apply` directly. One case needs an extra command beforehand: if the configuration uses modules, run `terraform get` first.